The IP allowlist endpoints of the Admin API are in beta and have two scopes for an Enterprise Admin API key. `read:ip_allowlist` reads the organization's IP allowlist and does nothing more. `write:ip_allowlist` both reads the allowlist and replaces it, so a key holding the write scope has no need for the read scope to view the current list.